`approved` covers three cases when it appears as the `status` of a spend limit increase request, which is a Claude Enterprise member's request for a higher limit. In the first, an admin approved the request explicitly. In the second, another admin action raised the member's spend limit. In the third, Anthropic support raised a spend limit on the organization's behalf. The Spend Limits API uses this one status for any request resolved with approval in these ways.